**Keys replaced whole across Claude Code managed settings files**

`fallbackModel`, `modelPicker`, `extraKnownMarketplaces` and `managedMcpServers` are exceptions to the usual combining of lists and nested blocks in Claude Code's file-based managed policy. When two files among `managed-settings.json` and `managed-settings.d/` set `fallbackModel`, the later chain replaces the earlier chain whole. The later `modelPicker` lineup replaces the earlier lineup whole as well. For `extraKnownMarketplaces` and `managedMcpServers`, replacement works per name: a later entry with the same name replaces the earlier entry whole.